**Heard there's a way to get 300k output tokens. Does that work with Claude Fable 5.2?**

Claude Fable 5.2 isn't on the list of supported models. The option you heard about is a beta on the Message Batches API: sending the `output-300k-2026-03-24` beta header raises the output limit to 300k tokens for these nine models:

- Claude Opus 5.5, Claude Opus 5, Claude Opus 4.8, Claude Opus 4.7, and Claude Opus 4.6
- Claude Sonnet 5.5, Claude Sonnet 5, and Claude Sonnet 4.6
- Claude Haiku 5.5

Both conditions matter, namely the Message Batches API and the beta header. For Claude Fable 5.2, the published max output is 128K tokens, which is the synchronous Messages API limit.